A platform administrator wants two things from a Model Context Protocol (MCP) community group: to become a member, and to have the group take on hiding tools from clients based on privilege level. She assumes one friendly person in the group can grant both.

The MCP Progressive Disclosure Working Group, which explores how tools, resources, prompts and tasks might be organized, routes these requests to different people. Approval of new WG Members rests with WG Member sponsors, so for membership she needs sponsors among the members. Her second request is different: organizing primitives by privilege level is currently beyond the group's mandate, so adopting it would expand the group's scope. Scope expansion requires Core Maintainer approval, and neither the leads nor a group consensus can grant it alone.